The memory protocol is an instruction that the Claude API adds to the system prompt automatically whenever the memory tool appears in a request's `tools`:

```json
{"type": "memory_20250818", "name": "memory"}
```

Developers don't need to send it. It directs Claude to use the `view` command on its memory directory before doing anything else, to record status, progress and thoughts while working, and to assume interruption, since the context window might be reset at any moment and unrecorded progress could be lost.